**An old email doesn't turn up when Claude searches Outlook**

An older message that's missing from Claude's results may have been moved out of your primary mailbox by a retention policy. Two workarounds exist: open the email in Outlook and paste its content into the chat, or return it to a primary mailbox folder. The Microsoft 365 connector covers all folders of the primary Outlook mailbox, its Archive folder included, but its search doesn't extend to the separate mailbox known as the Online Archive or In-Place Archive.